"Do we need three designs or one?" asks a contractor who builds ticket-summarizing jobs for help desk clients. One client reaches Claude through the Claude API, another through AWS, and a third through Google Cloud. All of them want last month's closed tickets summarized cheaply, with no rush.

One design covers them, provided that the clients use the right offerings. Batch processing for the Messages API, in which many requests are submitted together and handled asynchronously, is available with all models on the Claude API, Claude Platform on AWS, and Claude Models on Google Cloud (Anthropic managed). Its status is stable on all three. The contractor should confirm that the AWS and Google Cloud clients use those named offerings, then submit the tickets through the Message Batches API, poll for status, and match results to tickets by `custom_id`.